Claude in Chrome and Claude Cowork have separate permissions and are managed separately on Team and Enterprise plans, yet they match on one point about data handling. An admin checking whether the browser extension falls under a zero-retention arrangement will find that it doesn't, and the answer for Cowork is identical. Neither product supports zero data retention (ZDR).